A strategist who follows both online retail and digital health expects two prominent names to appear among the starting companies for his funding review, and neither does. The S&P Global plugin's funding-digest skill, in the anthropics/financial-services repository, explains both gaps in its sector seed reference, `sector-seeds.md`, which lists the starter companies, or seeds, for each sector.

Temu is excluded from the E-Commerce / Marketplace seeds because, in the reference's description, PDD Holdings, the company behind it, is a massive public conglomerate whose funding activity is captured via equity markets rather than venture rounds. Cerebral is excluded from the Digital Health seeds because, although still operating, it has faced significant regulatory issues. That second exclusion is conditional: Cerebral is included only if the user specifically requests it, so the strategist would need to ask for it by name.